**Scope of `eventId` deduplication in MCP Events**

`eventId` lets a client discard repeated events, for example across polls after a crash and restart. In the Model Context Protocol (MCP) Events extension (SEP-3415, Final, created 2026-10-05), that deduplication is scoped to a single subscription, defined by its `name` and `arguments`, no matter which delivery mode carries it. An upstream event that matches several subscriptions arrives on each of them with the same `eventId`. Every one of those subscriptions receives it, and the repeated ID across different subscriptions is not a duplicate.